Real customer traffic should wait until there is evidence that the customer's bucket is attached and receiving data. Getting that evidence under Enterprise Frontier Safeguards on Claude Platform takes both parties. The company sends a few trial requests via the workspace linked to the customer, including that customer's user profile ID. The customer then looks for new objects in their Amazon S3 bucket, or in their own folders on Google Cloud Storage, allowing time for them to show up. This exchange is the verification step.